The `tool_use` and `tool_result` pair cannot be split by a system instruction in the Claude Messages API. `tool_use` is the block in which Claude calls a tool, and `tool_result` is the block in the `user` turn that answers it. On select models, a mid-conversation `system` message carrying content (`text`, `tool_addition` or `tool_removal` blocks) returns a 400 error when it sits between the two. Its accepted spot in a tool loop is after the `user` turn holding the results.